# How the Claude apps gateway reports Postgres problems at boot

The Claude apps gateway needs a PostgreSQL database to start, and its location comes from `store.postgres_url` in `gateway.yaml`. Four boot messages correspond to four stages of using that setting.

The first stage is presence. With no Postgres configured, boot ends in a config validation error that names `store.postgres_url`, and setting the key resolves it. A throwaway container is enough for local development:

```bash
docker run --rm -p 127.0.0.1:5432:5432 -e POSTGRES_HOST_AUTH_METHOD=trust postgres
```

Parsing comes second. A URL listing several hosts, or a password containing an unencoded `/`, `?`, `#`, or `%`, produces `store.postgres_url in <path> is not a URL the gateway can read`. Versions before v2.1.290 print only `Invalid URL` or `URI error`. Name a single host and move the password to `store.password`.

Connecting is the third stage. The line `could not connect to Postgres at boot, attempt 1 of 3`, with any reason except `remaining connection slots are reserved`, means the database wasn't reachable yet, as on a cold instance whose network is still coming up. If boot then completes, nothing needs fixing. An exit with `could not connect to Postgres` calls for checking the URL, confirming it names one host, and testing the network path. When attempts time out instead of being refused, raise `store.connect_timeout_seconds`.

Permissions are last. The gateway's database role needs DDL rights, meaning the right to define database objects, on its schema. A permission error is fixed by granting the role `CREATE` on the gateway's schema. If the error reads `must be owner of table`, the role must also become the owner of the gateway's tables.